Contribution metrics in Claude Code are not supported for GitHub Enterprise Server (GHES). The feature requires repositories hosted on github.com, which rules out repositories on a self-managed instance. Usage metrics are unaffected: the analytics dashboard continues to show them for work done in GHES repositories. GHES support itself is offered on Team and Enterprise plans.